**Which desktop tools are active without any configuration?**

Write a method for a desktop tool and that tool is on; leave the method out and the API receives the tool as disabled. Further control comes from options shared with the browser toolset class, namely `configs`, `confirm`, and `tool_configs` (TypeScript: `toolConfigs`). Don't look for a URL policy, a file policy, or a state report, because those are browser-only. This describes `BetaAbstractComputerToolset20260801`, the beta class for the computer use tool in the Claude Python and TypeScript SDKs.